**Spotting new Claude Console organizations under a shared parent**

Suppose an organization owner creates a new Claude Console organization that sits under the same parent organization as their own. Anyone reviewing the tenant's history can find that action in the compliance activity feed, which Claude's Compliance API serves at `GET /v1/compliance/activities`. The event is labelled with the activity type `platform_organization_created`, and filtering on that value through `activity_types[]` isolates it.